How broadly an administrator wants to block Claude models in Claude Desktop on third-party (3P) decides what to write. To remove one version regardless of the date or provider prefix in its ID, use the full version, like `claude-opus-5-5`. To remove all 5.x Opus versions, give just the main version, `claude-opus-5`. To remove a whole family, now and as later models arrive, write `opus`, `sonnet`, `haiku`, or `fable`. Each of these goes in the `deniedModels` list, supported from version 20.10192.0:

```json
{
  "deniedModels": ["claude-opus-5"]
}
```